`RawContentBlockDeltaEvent` and `TextDelta`, both in the `Anthropic\Messages` namespace of the Claude PHP SDK, identify the streamed events that carry text. A delta is an incremental piece of a content block. When an event is a `RawContentBlockDeltaEvent` and its `delta` is a `TextDelta`, the new text is in `$event->delta->text`. Here `$stream` comes from `$client->messages->createStream()`.

```php
use Anthropic\Messages\RawContentBlockDeltaEvent;
use Anthropic\Messages\TextDelta;

foreach ($stream as $event) {
    if ($event instanceof RawContentBlockDeltaEvent && $event->delta instanceof TextDelta) {
        echo $event->delta->text;
    }
}
```